**Changing a field that an update cannot touch**

Suppose a vault credential in Claude Managed Agents (beta) was created with the wrong `client_id` or `token_endpoint`. Neither can be edited, and the same holds for `secret_name` and `mcp_server_url`. The fix is replacement: archive the old credential, then create another. Because the archive operation purges the stored secret and releases the key, the new credential can reuse that key within the vault.